The `is_error: true` flag on a `tool_result` gives a harness (the code that runs tool calls) a way to answer a misnamed call from Claude Sonnet 5.5 without aborting. The result should state the exact expected name. If the model called `bash` and the declared tool is `Bash`, the error text says that the name is `Bash`. Claude Sonnet 5.5 usually corrects the call on its next turn.